**Finding out what Claude Desktop read from its policy**

Notices that extensions or developer MCP servers are disabled don't tell an administrator which setting turned the feature off. A diagnostic report shows the values that Claude Desktop actually read: choose **Help > Troubleshooting > Generate Diagnostic Report**, then **Export to file**. Inside the resulting `.zip`, one file gives the values of `isLocalDevMcpEnabled` and `isDesktopExtensionEnabled` and flags either as a default when the Claude Desktop policy left it unset. That file is `managed-config.txt`, and its absence means that no policy key was read at all.